**Can I hand the output of an MCP server's tool listing straight to Claude's `tools` parameter? I'm using TypeScript and both seem to describe tools the same way.**

They are close, but one field name differs, so map each tool first. The Model Context Protocol (MCP) calls a tool's input schema `inputSchema`, while an Anthropic tool definition in the Messages API calls it `input_schema`. The `name` and `description` fields carry over unchanged. The TypeScript "Build an MCP client" tutorial (TypeScript MCP SDK 2.0.0 or higher) does the mapping after it connects:

```typescript
const toolsResult = await this.mcp.listTools();
this.tools = toolsResult.tools.map((tool) => ({
  name: tool.name,
  description: tool.description,
  input_schema: tool.inputSchema,
}));
```

`this.mcp` is the MCP `Client`, and `this.tools` is typed `Anthropic.Tool[]`. That array is what the client passes as `tools` when it calls `messages.create`.